O6 is the label that one Claude marketplace listing attaches to the efficiency requirements of the Orchestrated pillar. The listing says that its plugin enforces those requirements, and it classes the plugin as SOSA Level 3. That plugin is Token Efficiency Audit, whose stated work is auditing and optimizing token usage.